Olu, a developmental biologist, has five ideas for using Claude in his lab, jotted on sticky notes. A month from now he suspects he won't remember which ones he tried or whether they helped.

In Claude Academy's AI Fluency for Scientists (beta), these trials get a file of their own. In the course chat, Olu asks Claude to add a file called "experiments" to his folder as a table with three columns: Experiment, Hypothesis and Results. Claude fills the first two columns with the five experiments from earlier in the conversation and a hypothesis for each, one experiment per row. When Olu opens the file, he should see five rows with the Results column empty. Each time he tries an experiment, such as having Claude critique his figure drafts, he fills in the result himself.